Threshold compaction (beta) on Claude Opus 5.6 has two recommended floors for `max_tokens`, the request limit that also caps the summary. The general floor is 16,000, since Claude Opus 5.6 writes long summaries. At the `xhigh` or `max` effort level the floor becomes 64,000, and the response should be streamed. A limit set too low can truncate or drop the summary without the Claude Messages API returning an error.